# Decision guide: is AI Fluency for Scientists the right course for you?

Use these questions to decide whether to take AI Fluency for Scientists (beta), a structured Claude Academy program on approaching your work in an AI-fluent way.

**Do you work in the life sciences?** The course is written for working life scientists, whether the job is at the bench, computational or clinical.

**Are you new to AI?** That is no obstacle, because no AI experience is required.

**Can you spare about 3 hours?** That is the total length of its 40 lessons.

**Do you need a credential?** Look elsewhere if so. This course offers no completion badge.

**Do its skills match what you lack?** It teaches three abilities:

- Getting help with the analysis of sensitive data without sharing the data itself.
- Requesting answers that you can check, with the code, the assumptions and the sources on display.
- Handing off an entire workflow and then testing whether the result deserves your trust.

**Would you use what it has you build?** Three working products come out of the lessons:

- If you keep re-explaining your project, you build a workspace where Claude already knows your research.
- If you want to follow the literature, you build an agent that finds new papers in your field and reports to you every week.
- If you wonder whether a new model is an improvement for you, you build a five-task benchmark that shows whether it is better at your work.